**Tracing an odd result from the report**

An easy case comes back as a failure in a Claude API eval, and the reviewer wants to know whether the model or the eval is to blame. Running the case again is unnecessary as long as the harness stored its complete history of messages, tool activity, errors and grading. That history is the case's saved trajectory. A reviewer with the report's full viewer finds it rendered under the Transcripts tab, while the lite report reaches it through the link on the per-case row.